A developer has split a long job among several small agents, and each time one passes work to the next, important details go missing. Duvo's engineers met the same failure while building agents for retail and CPG operations. Ondrej Romancov, Duvo's Head of Product Engineering, said in Anthropic's case study: "Before the SDK, critical context disappeared between agent handovers." The SDK he meant is the Claude Agent SDK, a collection of tools for building agents on top of Claude Code. Duvo changed its design after adopting it. The company now runs one capable agent per job and gives that agent access to all the tools it needs. According to Romancov, context then stays intact across the entire operation.